An agent's skills have to be present on disk before its first tool call in a self-hosted sandbox for Claude Managed Agents. If your own code fetches them, file permissions are your responsibility, while the SDK and the `ant` CLI set the executable bit for you. On the SDK route, supplying `client` and `session_id` to `AgentToolContext` gets the download handled, and each skill ends up under the working directory at `{workdir}/skills/<name>/`.